**Reading `error_description` on a refused linked billing code exchange**

`error_description` narrows down an `unauthorized_client` error from the code exchange in Claude Platform OAuth linked billing (beta). The text `the client is not registered for this grant` means that the app has no operator service account. A description that names a workspace problem means that the default workspace is missing or archived, or that the operator service account isn't a member of it. A service account that the Claude Console reports as no longer existing has its own procedure. Take any remaining cause to Anthropic support or your Anthropic account team.